**Q: So the legal-clinic plugin calculates my filing deadlines when I add them, right?**

No. The deadlines skill in the legal-clinic plugin (Claude for Law School Clinics, in Anthropic's claude-for-legal repository) does not compute deadlines. The student works out the due date and enters it through this flow:

```
/legal-clinic:deadlines --add
```

The entered date is compared with a plausibility range, which is a rough window for that type of deadline. When the date falls outside the range, the flow flags it for re-check. The purpose is to catch gross arithmetic errors in the student's own work. For example, the California bands put an answer to a complaint outside unlawful detainer at about 30 days after service, so an entry that lands outside that window would be flagged for the student to check again.